A junior analyst can see only two of her firm's Clear Street accounts. She is curious whether asking through Claude would show her the whole firm's book, and whether she needs a new username to try.

Neither is the case with the Clear Street Studio connector for Claude, according to its marketplace listing. She signs in with her existing Clear Street Studio login, and Claude only sees the accounts and data that her Studio permissions allow. The listing adds: "Every request is checked against your entitlements by Clear Street's own services." Entitlements here are the access rights attached to her login, so a question about "all accounts" covers only the two she can reach. Her login also needs AI connector access enabled, which she requests from her Clear Street representative.